**Q: I maintain an MCP server that uses only the core protocol. Did the arrival of an extension framework put my compatibility at risk?**

The framework itself does not. SEP-2133 (created 2025-01-21) defines the Model Context Protocol extension framework as purely additive to the core protocol, so it raises no backwards compatibility concerns with the core specification. An extension here means an optional addition that defines capabilities beyond the core.

The exception concerns individual extensions, each of which may have backwards compatibility concerns of its own. If you later adopt a particular extension in your server, that extension's compatibility is a separate question from the framework's. SEP-2133 is Final and reflects the design as accepted, while the current MCP specification carries any later changes.